A paid Claude plan is the plan condition that Anthropic states for using Claude inside Microsoft's spreadsheet, presentation, document, and email apps. Any paid plan qualifies, and the release status of each app is general availability. The products in question are Claude for Excel, Claude for PowerPoint, Claude for Word, and Claude for Outlook, which together make up Claude for Microsoft 365.